A developer is adding Claude to a bike-rental chatbot whose C# code talks to models through Microsoft's common chat interface. She plans to give the bot tools, and needs the exact setup that turns her Anthropic client into something the existing code accepts.

The Anthropic C# SDK does this with `AsIChatClient`, which exposes an `AnthropicClient` as an `IChatClient`, the interface from `Microsoft.Extensions.AI.Abstractions`. The model ID is passed as a string, and a builder chain adds function invocation:

```csharp
using Anthropic;
using Microsoft.Extensions.AI;

AnthropicClient client = new();

IChatClient chatClient = client.AsIChatClient("claude-opus-5-6")
    .AsBuilder()
    .UseFunctionInvocation()
    .Build();
```

The order is `AsIChatClient`, `AsBuilder`, `UseFunctionInvocation`, then `Build`, with `using Microsoft.Extensions.AI;` at the top of the file. The plain `new()` client reads its settings from the `ANTHROPIC_API_KEY`, `ANTHROPIC_AUTH_TOKEN` and `ANTHROPIC_BASE_URL` environment variables.